# How fullscreen rendering changes the Claude Code terminal

Fullscreen rendering is a research-preview display mode for the Claude Code CLI, switched on with `/tui fullscreen`. It draws the interface on the terminal's alternate screen buffer, the same surface that `vim` and `htop` use.

The easiest way to recognize the mode is to watch the input box while Claude works. In fullscreen rendering it stays pinned to the bottom of the screen as output streams in, so a motionless input box means fullscreen is active. Claude Code also keeps only the currently visible messages in its render tree, which holds memory use constant however long the conversation grows.

Since the conversation sits in the alternate buffer and not in the terminal's scrollback, `Cmd+f` and tmux search are no longer the way to find earlier text. Press `Ctrl+o` to enter transcript mode, then press `/` to search, or `[` to write the conversation out to scrollback.

Mouse events are captured and handled by Claude Code itself. In-app selection takes the place of the terminal's native click-and-drag, and the wheel moves through the conversation. Anyone whose workflow suffers from mouse capture can turn it off and still keep the flicker-free drawing.

One consequence of in-app mouse handling is that collapsed output becomes clickable. A click on a collapsed tool result opens the tool call and its full output together, and a second click folds them back. Messages with nothing more to show do not respond to clicks. The same gesture expands a dim `Message from @<sender>` line sent by a teammate or another agent running in the session and, from v2.1.257, the output of a `!` shell command.